**I thought the Claude Code resume list could only ever show sessions from the folder I'm in. Is there a way to see more, or less?**

There are shortcuts for both. In the session picker, opened with `/resume` or `claude --resume`, three keys change the scope, and each one toggles:

- `Ctrl+A` shows sessions from all projects on this machine. Pressing it again returns to the current repository.
- `Ctrl+W` shows sessions from all worktrees of the current repository. A second press returns to the current worktree. This shortcut is only shown in multi-worktree repositories.
- `Ctrl+B` narrows the list to sessions from the current git branch. Pressing it again shows all branches.

If you don't see `Ctrl+W` offered, check whether the repository has more than one worktree.